The inference provider in self-hosted Claude Managed Agents is the service that runs the model for your server, and it receives conversation content on every model call. Your server (`cma-server`) runs the agent loop, and each time the agent needs the model, it sends the provider the whole conversation so far, including tool inputs and tool results. The Claude API is the default provider, and you can configure another one. Running the service, its database, and the sandboxes yourself therefore does not keep conversations inside your network.